**Looking up a model's context window and `max_tokens` ceiling**

To learn how many input tokens a model's context window holds, or how high the `max_tokens` parameter can go with that model, an application can read the Claude API's beta `GET /v1/models` response. The window size appears in `max_input_tokens` and the parameter ceiling in `max_tokens`, and code should handle `null` in both. These values sit beside the unique `id`, the readable `display_name` and the fixed `type` of `"model"` in each `BetaModelInfo` entry of `data`.